**Q: Should I look for a pagination cursor in an MCP `skills/get` response? And do caching hints come back the way they do on resource reads?**

There is no cursor to look for. SEP-2640, the MCP Skills Extension (created 2026-04-23), states that a `skills/get` result carries no pagination cursor, because the method returns a single skill entry and a single entry is not a list.

Caching is undecided. `resources/read` results carry the base protocol's caching attributes `ttlMs` and `cacheScope`, which come from SEP-2549. SEP-2640 leaves open whether a `skills/get` result should carry them too, so it neither requires nor rules out those attributes there. What it does settle is that the entry is a snapshot of the skill as the server holds it at that moment.